An auction site writes lot descriptions while bidding is live. An older code path calls Claude Opus 4.6 and a newer one calls `claude-opus-4-7`, both with `speed: "fast"`. The older path still returns text; the newer one fails outright.

Fast mode, the option that `speed: "fast"` requests, was removed for Claude Opus 4.7 on July 24, 2026. The two models treat the setting differently: Claude Opus 4.6 falls back to standard speed, whereas Claude Opus 4.7 returns an error.

Claude Opus 4.7 itself remained available, so dropping `speed: "fast"` from the newer path gets requests through at standard speed. If the site needs fast mode during live bidding, the migration targets named at the removal were Claude Opus 5 and Claude Opus 4.8.